**What access to request before starting**

Hannah, a contractor, has been asked to make Claude respond in a client's GitHub repository while using the client's cloud account for the model calls. She wants to send one access request rather than discover missing rights halfway through.

Running Claude Code GitHub Actions through a cloud provider calls for rights in two places. On GitHub, Hannah needs admin access to the repository where the action runs, because she has to install a GitHub App and add secrets. In the cloud account, she needs permission to create identity resources, which depend on the provider:

* **AWS (Amazon Bedrock)**: IAM roles and OpenID Connect (OIDC) identity providers
* **Google Cloud (Agent Platform)**: Workload Identity Federation resources and service accounts
* **Azure (Microsoft Foundry)**: Microsoft Entra applications

Claude model access on the chosen provider is a further prerequisite, so her request should cover that as well.